A white-label tutoring engine has three kinds of buyers: individual parents, tutoring agencies, and a publisher that embeds Claude in an app for its own subscribers. All of them have user profiles on Claude Platform. The founder assumes that one no-retention promise can cover the whole list.

It can't. On the models that the company's terms cover, zero data retention (ZDR) may be offered only to eligible business customers, which leaves out the individual parents. The agencies need checking, since not all end customers are eligible and having a user profile doesn't make one eligible. The publisher falls under a further limit. When an end customer serves Claude to customers of its own, only its internal use can get ZDR. Even if the publisher proves eligible, requests from its staff can qualify, while those from its subscribers can't.